To learn which licenses a team accepts, which trigger review and which are banned, Claude looks to the team's uploaded open source policy, when there is one. Ownership of OSS review (often engineering, with legal signing off), the escalation route for copyleft obligations and the work-product header all come from the practice profile at `~/.claude/plugins/config/claude-for-legal/ip-legal/CLAUDE.md`. Reading that file comes ahead of any dependency scan, and an absent profile or one with leftover placeholders means stopping to run:

```
/ip-legal:cold-start-interview
```

These instructions belong to `oss-review`, the license compliance skill in the ip-legal plugin of Anthropic's claude-for-legal repository.